If rendering or participant state is mismatched in a macOS app built with the Zoom Video SDK, the first suggested step is to line up the app's UI updates with the delegate event order. Reconnects and window lifecycle transitions also need explicit handling. These two steps are the recommendation of the Zoom plugin's macOS troubleshooting guide, under "Render or participant state mismatch", in Anthropic's `knowledge-work-plugins` GitHub repository.